A shell plus file reading and writing, with every other built-in tool off, can be declared in Terraform for Claude Managed Agents (beta). The baseline for the toolset is disabled first, and then `bash`, `read` and `write` are enabled one by one. The toolset name `agent_toolset_20260401` and the tool names appear as keys. This value belongs in the `tools` argument of an `anthropic_beta_agent` resource:

```hcl
tools = [
  {
    agent_toolset_20260401 = {
      default_config = { enabled = false }
      configs = [
        { bash = { enabled = true } },
        { read = { enabled = true } },
        { write = { enabled = true } },
      ]
    }
  },
]
```